**Is there a pattern to where the `BetaManagedAgents...` classes live?**

I keep hunting for namespaces whenever I touch a new part of Claude Managed Agents in C#. Today it's vaults. Is there a rule I can memorize?

**Answer.** Yes: a type sits in the namespace named after the resource it belongs to. Take the resource from the `client.Beta` call you are making and find its types under `Anthropic.Models.Beta`:

```csharp
using Anthropic.Models.Beta.Agents;       // client.Beta.Agents
using Anthropic.Models.Beta.Environments; // client.Beta.Environments
using Anthropic.Models.Beta.Sessions;     // client.Beta.Sessions
using Anthropic.Models.Beta.Vaults;       // client.Beta.Vaults
```

For your vault code, that means `Anthropic.Models.Beta.Vaults`. The rule gives you the namespace, but not the exact class names, so look those up in the C# SDK repository rather than guessing them.